**Q: `GH_TOKEN` is set in the session, runner sits behind a self-hosted Agent Proxy, `gh` can't get into github.com. Bad token?**

The token may be fine. In a Claude Code self-hosted environment (public beta on Team and Enterprise plans), a `GH_TOKEN` in the session doesn't give `gh` access to github.com when the session is behind a self-hosted Agent Proxy.

The usual pattern for a runner image that includes the GitHub CLI is to have the wrapper script mint a short-lived, least-scoped `GH_TOKEN` per session and to allow `api.github.com`, so that `gh` reaches GitHub with the token's access. The self-hosted Agent Proxy is the exception to that pattern, so setting the variable in the session isn't enough there.